**`tool_info` is omitted, never `null`, unlike `tool_name` or `media_type`**

`tool_info`, the object saying who runs or provides a tool, appears on `tool_use` blocks in Inference hooks tool call frames and is left out everywhere else. It never takes the value `null`. Fields like `tool_name` and `media_type` behave differently and can be `null` when unknown. The values a parser can rely on are `type`, a `text` block's `text`, and a `tool_result` block's `content` and `is_error`. Inference hooks are offered only to Claude Enterprise organizations.